You already have a browser or a desktop that you want Claude to work in, and your code is written in TypeScript or Python. In that case you can run the browser use tool or the computer use tool directly from Anthropic's SDK for that language while keeping the browser or desktop on your side. The pieces that make this possible are the browser toolset class and the computer toolset class, both of which are in beta.